A recruiting platform's engineer wants a search box: paste the ID of a login that Claude uses from Slack and see everything that happened to it. His first version returns only part of the records.

The login is a Claude Tag Bundle credential, and the Activity Feed places its `id` in a different field depending on the event:

| Event | Field |
| --- | --- |
| `ccr_agent_proxy_credential_created`, `ccr_agent_proxy_credential_updated`, `ccr_agent_proxy_credential_deleted` | `credential_id` |
| `ccr_agent_proxy_rule_created`, `ccr_agent_proxy_rule_updated` | `injected_credential_id` |
| `ccr_agent_proxy_rule_deleted` | `cascade_trigger_credential_id` |

Rule events describe the hosts and paths that get the credential. The last row holds only for a credential deleted with the Claude Tag API (beta, Claude Enterprise organizations only). His search needs all three fields, and other rule events have to be matched through `rule_id` to their `ccr_agent_proxy_rule_created` event, if one was recorded.